**What is "contextual retrieval"? People keep mentioning it when they talk about RAG with Claude.**

Contextual retrieval is a technique for making a RAG (retrieval-augmented generation) pipeline more accurate. A RAG pipeline splits your documents into smaller pieces, called chunks, and searches those chunks to find material for answering a question. The splitting step has a built-in weakness: once a document is cut up, each chunk loses its link to the broader context of the document it belonged to. Contextual retrieval targets that weakness by having Claude write a short piece of context for each chunk before the chunk is indexed. Claude Academy teaches it in the course on Claude with Google Cloud's Vertex AI.